Signing in to Claude for Excel, an accountant named Wen enters the gateway URL and token from her IT team. The add-in then asks her to type a model ID, which colleagues at her previous job never had to do.

This prompt is how the Claude Office add-ins (Claude for M365) usually respond when model discovery comes up short on a gateway using `gateway_api_format: anthropic`. At sign-in the add-in calls the gateway's `GET /v1/models` endpoint and sends test requests to the models listed. It usually asks the user for a model ID in two cases: the response lists no Claude models, or the gateway refuses or doesn't answer the test requests to the listed models.

Wen can enter a model ID, and her IT team can check the gateway for those two conditions.